**How can I tell when someone connects a new GitHub repo to Claude Code Review?**

I'm pulling our activity feed from the Compliance API and want to see when repos get added to code review. Which event is that, and what does it tell me?

Look for activities of type `claude_code_review_repository_added` in the results of `GET /v1/compliance/activities`. One of these records that a repository was added to the org-level Claude Code Review configuration. Four string fields describe the addition: `config_id` is the ID of the repository configuration, `repo_name` is the repository's name, `repo_owner` is the GitHub organization or user that owns it, and `trigger_mode` says when code review is triggered. The activity also has an `actor` field, plus an optional `created_at`.